**Q: So I've got two indexes behind the Retriever now. Do I have to load every document into the vector one and then again into the BM25 one myself?**

No, one call covers both. In Claude Academy's Building with the Claude API course, the Python `Retriever` class wraps search indexes such as `VectorIndex` (semantic search with embeddings) and `BM25Index` (lexical search with BM25), and its own `add_document` method passes each document to every one of them:

```python
def add_document(self, document: Dict[str, Any]):
    for index in self._indexes:
        index.add_document(document)
```

`self._indexes` is the list of indexes given to the `Retriever` constructor. The loop works because each wrapped index implements an `add_document()` method of its own, so the same document dictionary reaches all of them.